**Q: My Windows Zoom Meeting SDK app needs to push typed captions into a meeting. Which call does that?**

Use `IClosedCaptionController::SendClosedCaption(captionText)`. The captions and transcription guide in the Zoom plugin (anthropics/knowledge-work-plugins) notes that the call only works if the sending user has been assigned the closed caption (CC) privilege, which the host grants. Its example passes a wide string and reads `SDKERR_NO_PERMISSION` as having no permission to send captions. Here `g_captionController` is the `IClosedCaptionController*` obtained from `GetMeetingClosedCaptionController()`:

```cpp
void sendManualCaption(const wchar_t* captionText) {
    if (!g_captionController) return;
    
    // Only works if you have been assigned CC privilege
    SDKError err = g_captionController->SendClosedCaption(captionText);
    if (err == SDKERR_SUCCESS) {
        std::cout << "Caption sent" << std::endl;
    } else if (err == SDKERR_NO_PERMISSION) {
        std::cerr << "No permission to send captions" << std::endl;
    }
}
```